Sorting remote sessions by update time and filtering them by update time go together in the Claude Compliance API: neither is accepted alone on `GET /v1/compliance/apps/sessions/remote` (remote sessions run in the cloud). The filter can set a starting point only, since `updated_at.lt` and `updated_at.lte` are not offered, and organization is the one further way to narrow results. Omitting the bound or adding another filter returns a 400 `invalid_request_error`:

```text
order_by=updated_at requires updated_at.gte or updated_at.gt, and allows no other filter except organization_ids[].
```